The live Models API and the current Claude Platform documentation are the places to answer per-model and per-platform questions. Typical questions are what happens when `thinking` or `effort` is omitted, whether a model accepts `effort`, which effort levels it supports, and whether a feature is available on Amazon Bedrock, Vertex AI or Microsoft Foundry. Defaults, parameter support and platform availability all change across releases, so the answers should be looked up and never assumed.